`cache_miss_reason` set to `null` within a `diagnostics` object is the pending state of Claude API cache diagnostics:

```json
{"cache_miss_reason": null}
```

The comparison with the previous request was still running at the moment the response was serialized, which can occur when a response starts very quickly. This is distinct from the whole `diagnostics` field being `null`. Treat the pending value as inconclusive and check the result on the next turn.